**One policy for the toolset plus both web tools disabled: can a single value express that?**

*Experienced with Rust, setting up Claude Managed Agents (beta), and I'd like the whole thing in one chain.*

Yes. The agent toolset takes a default through `.default_config(...)` and settings for individual tools through `.add_config(...)`:

```rust
let toolset = BetaManagedAgentsAgentToolset20260401Params::new()
    .default_config(
        BetaManagedAgentsAgentToolsetDefaultConfigParams::new()
            .permission_policy(BetaManagedAgentsPermissionPolicy::auto()),
    )
    .add_config(BetaManagedAgentsWebFetchToolConfigParams::new().enabled(false))
    .add_config(BetaManagedAgentsWebSearchToolConfigParams::new().enabled(false));

let params = AgentCreateParams::builder()
    .name("Coding Assistant")
    .model("claude-opus-5-6")
    .build()
    .add_tool(toolset);
```

Every type shown comes from `anthropic::types::beta::agents`, and `.add_tool(toolset)` is what attaches the toolset to the agent. Since the default policy is `auto`, tool calls can pause for approval, and your event stream loop must answer them.